**Why do Python examples for Claude use `next(...)` to print a reply? Seems overbuilt for one string.**

A Claude Messages API response doesn't hold one string. Its `content` is an array of typed blocks, and the `text` block isn't guaranteed the first position, since it can follow a `thinking` block. That is relevant on models such as Claude Opus 5.6 (`claude-opus-5-6`), where adaptive thinking is always on. Selecting by type works whichever block leads:

```python
import anthropic

message = anthropic.Anthropic().messages.create(
    model="claude-opus-5-6",
    max_tokens=1024,
    messages=[{"role": "user", "content": "Hello, Claude"}],
)
print(next(block.text for block in message.content if block.type == "text"))
```

The generator skips each block whose `type` isn't `"text"`, and `next` returns the text of the first one that matches.